# Design note: stating when a required tool may be called

**Problem.** In the Claude API, `tool_choice={"type": "any"}` obliges Claude to call some tool on every request. A support chatbot that works over SMS has a lookup tool that needs a username, and many messages do not contain one.

**Approach.** The Claude Cookbook "Tool choice" notebook (published May 15, 2024) writes the rule in two places. The first is the tool definition. A definition consists of `name`, `description`, and `input_schema`, and the `description` can carry a precondition as well as a summary. In Python:

```python
{
    "name": "get_customer_info",
    "description": "gets information on a customer based on the customer's username. Response includes email, username, and previous purchases. Only call this tool once a user has provided you with their username",
    "input_schema": {
        "type": "object",
        "properties": {
            "username": {
                "type": "string",
                "description": "The username of the user in question. ",
            },
        },
        "required": ["username"],
    },
}
```

The second place is the system prompt. It tells Claude that it communicates only by text message, that a tool call needs enough information to be accurate, that `get_customer_info` is off limits until a username has been supplied, and that Claude should ask for a missing username. The other tool, `send_text_to_user`, gives Claude a way to ask.

**Observed result.** On Claude Haiku 5.5 (`claude-haiku-5-5`), "I need help looking up an order" produced a `send_text_to_user` call requesting the username. Appending "My username is jenny76" produced a `get_customer_info` call.

**Constraint.** The design relies on forced `tool_choice`, which Claude Opus 5.5, Claude Sonnet 5.5, and Claude Fable 5.1 refuse with a 400 error.